**Charting claims and monitoring dockets**

An element-by-element chart for a patent or a civil cause of action is produced in Anthropic's Claude for Legal by `/litigation-legal:claim-chart`, which invokes the Claim Chart Builder. Monitoring court dockets for filings and deadlines happens on a schedule, through an agent called the Docket Watcher. The `litigation-legal` plugin holds both, and what they produce is a draft for attorney review.